**A folder that lost Bypass permissions after a Claude Desktop update**

After updating to Claude Desktop v3.6556.1 (2026-10-22), a Code folder that had been on Bypass permissions opens in its default mode. Choosing Bypass permissions again and confirming restores it. On SSH hosts and WSL distributions, previous choices more permissive than the default stopped applying as well. Both results came from that release's change to how the permission mode is stored: one saved value for this computer, one for each SSH host, and one for each WSL distribution.